A smart-home assistant discovers devices after a chat begins, so its developer marks every tool as "load later" on the opening request. That request comes back with a 400 error.

In the Claude API, `defer_loading: true` marks a tool in the `tools` array as deferred. Deferring all of them can get a 400. If a conversation may ever use tools, at least one non-deferred tool should be declared from the first request. Here that could be a tool that lists rooms, which works before any device connects, while the device controls stay deferred.

Timing matters on models with preserved thinking, such as Claude Fable 5.2, where earlier `thinking` blocks are checked against the tool set. A regular tool must never be appended mid-conversation, so the non-deferred one belongs in the array from the start.